# Lab Exercise: Shortening a Claude Tutoring Agent

**Setup.** You have a multi-turn math tutor built on the Claude API. It calls tools to fetch practice problems, writes notes between those calls that the interface hides, and then replies to a student. Someone has proposed paying for fast mode, the `speed` setting that buys faster output.

**Step 1: Count what gets written.** Sort the output of several sessions into thinking, notes between tool calls, and replies. Claude writes tokens one at a time, so each group, thinking included, adds to the time to finish, and anything left unwritten is time saved.

**Step 2: Prepare variants that add no cost.**

- *A:* an output shape, meaning a stated form for replies.
- *B:* a lower effort level, the setting for how many tokens the model spends.
- *C:* an instruction to skip the notes between tool calls.

A and B reduce output tokens, which acts on the same latency term as fast mode with no extra spend. They must pass the eval, your scored set of sessions, exactly as fast mode would have to. C qualifies for testing only because no one sees the notes. Treat it as a hypothesis: on long tasks such commentary can help the model stay on track, so look for quality loss in the longest sessions.

**Step 3: Fix the eval before scoring A.** A scripted student who sends the same messages regardless of the tutor's words cannot show what shorter replies do. A terse hint changes what the student sees, and the next message may differ as a result. Use user turns that respond to the tutor's actual replies.

**Hand in:** seconds and quality for each variant.